**`issueLabels` and `issueLabelCreate` in Linear**

`issueLabels(filter, first)` lists workspace labels in the Linear GraphQL API, or team-scoped labels if a `team` filter is given. `issueLabelCreate` makes a label from the input shown below. As the linear-api skill reference in Anthropic's claude-tag-plugins repository explains, a null `teamId` produces a workspace label, and `parentId` is used for label groups.

```graphql
issueLabels(filter, first)
issueLabelCreate(input: {name, color, teamId, parentId, description})
```